Three tickets need writing at a telecom operator, where field planners want Claude to query a cell-tower maintenance server that runs only on the internal network. The project manager has to know what each ticket contains and who takes it.

The work is an MCP tunnel in Claude Enterprise, which makes a private Model Context Protocol (MCP) server available in claude.ai. With access already granted by Anthropic, it divides as follows:

1. An Owner (a member with the Owner or Primary Owner role) creates the tunnel and its tokens in claude.ai under **Organization settings > Tunnels**.
2. The infrastructure team takes those tokens and runs the tunnel stack inside the operator's network. The stack is a few containers built from images that Anthropic publishes.
3. The Owner returns to claude.ai and adds a connector under **Organization settings > Connectors**.